The Orion plugin for Claude gives advisors a read on their opportunity pipeline. It shows where opportunities stand, what is stalled and what is close. It also produces a prioritized list of prospects and clients worth reaching out to next. Orion presents this use under the heading "Understand business opportunities," as part of a plugin that connects Claude to Orion Connect and the Redtail CRM.